# Decision Guide: Which Claude API Browser Action Fits?

The browser toolset in the Claude API's beta Messages reference includes four actions that are easy to sort by asking what has to happen in the page.

**Does a key or shortcut need to be pressed?** That is the job of `key`, with input type `BetaBrowserKeyInput`. A chord, which is a key combined with modifiers, is written with "+", as in "ctrl+a" or "cmd+shift+p". Several presses in a row are separated by spaces, as in "Backspace Backspace Delete". Familiar names work too: "Return", "Tab", "Escape" and "BackSpace" are supported.

**Must the key stay down for a while?** Choose `hold_key`, whose input type is `BetaBrowserHoldKeyInput`. It keeps a key or chord pressed for a duration and releases it afterward. No new notation is needed, because its key names and "+" syntax match those of `key`.

**Should the cursor move without clicking?** The `hover` action (`BetaBrowserHoverInput`) places the cursor on a coordinate or an element and performs no click. If a click is wanted, `left_click` is a separate action that left-clicks at a viewport coordinate or on an element by reference.

**Is a computed value from the page required?** Use `javascript_exec` (`BetaBrowserJavaScriptExecInput`). It runs JavaScript in the page context, and its result is whatever the last expression evaluates to. One rule applies to the code: write the expression itself and do NOT use `return`. To get the page address, for example, the script is simply:

```js
window.location.href
```